A researcher with appointments at two universities complains that the second university has vanished from her Claude Desktop account menu. Both schools have Claude organizations, and the first one manages Claude Desktop with the Enterprise Admin Console.

The first university's administrator had turned on **Require this organization in Claude Desktop**, found under **Desktop sign-in** in **Organization settings > Desktop 3P > Connection**. While a user is in that organization, the account menu lists another organization only if that organization has the same switch on. One more condition applies if the first university also has **Block other accounts after a member signs in** turned on: while the app runs on its configuration, the second university must also be allowed, for example through the **Allowed organizations** list, and have **Require this organization in Claude Desktop** on before it appears.